Claude for financial services is Anthropic's offering for financial institutions. It addresses four parts of the industry: banking, insurance, asset and wealth management, and fintech. According to Anthropic, Claude helps leading institutions in these fields improve how they serve clients and markets and how they manage risk. Anthropic presents the offering under the line "Your financial competitive edge, from signal to decision."